Shutting down a side project, an engineer at a crossword-generator studio tries to unregister its encryption key from Claude Platform on AWS, and the request is refused. She also notices that her role attempted this despite a deny on `Create*`, `Update*`, and `Delete*`.

Both observations have an explanation. The call was `DELETE /v1/organizations/external_keys/{id}`, authorized by `DisableKey`, which removes a customer-managed encryption key (CMEK) registration. It is rejected as long as any workspace uses the key, so it can succeed only once none does.

As for the deny, `DisableKey` and `RegisterKey` match none of those three IAM wildcards. Blocking every write under `/v1/organizations/external_keys` requires denying these by name, with `Resource: "*"` because they are account-scoped:

```text
aws-external-anthropic:RegisterKey
aws-external-anthropic:UpdateKey
aws-external-anthropic:DisableKey
```